An escape-room company's hint generator has been sitting in its waiting loop since morning. The C# code submitted all the puzzles to Claude as one job and keeps checking the status on the object it received at submission, which it never replaces.

With the Message Batches API in the Anthropic C# SDK, a newer status comes from calling `client.Messages.Batches.Retrieve` with the batch's ID and assigning the returned object back to the `batch` variable. The reassignment belongs inside the polling loop, so that the `while` condition tests the refreshed `ProcessingStatus` each time around:

```csharp
while (batch.ProcessingStatus != "ended")
{
    await Task.Delay(TimeSpan.FromSeconds(60));
    batch = await client.Messages.Batches.Retrieve(batch.ID);
}
```

Calling `Retrieve` without `batch =` leaves the loop looking at the old object. The `Task.Delay` line puts 60 seconds between checks. When the status reads `"ended"`, the loop exits and `ResultsStreaming(batch.ID)` supplies the hints.